**Telling one routine trigger failure from another**

Code that triggers a Claude Code routine over HTTP can learn what kind of failure occurred by reading the `type` nested inside the `error` object of the response body. A missing routine, for instance, produces `{"type": "error", "error": {"type": "not_found_error", "message": "<string>"}}`. Other inner values include `authentication_error` and `rate_limit_error`. This two-level structure is the standard Anthropic error envelope, and the experimental routine fire endpoint uses it for its errors. A routine here means a saved prompt, repositories and connectors that run on Claude Code on the web.